Two sets of CA (certificate authority) certificates are available to Claude Code for TLS connections: the Mozilla CA set that ships with it, named `bundled`, and the operating system trust store, named `system`. Both are listed by default (`bundled,system`). The OS store has a runtime condition: it needs `tls.getCACertificates`, so it is read by the native binary and by npm installs on Node 22.15 or later, but not by npm installs on older Node versions. To change the list, put comma-separated names in the `CLAUDE_CODE_CERT_STORE` environment variable.

```json
{
  "env": {
    "CLAUDE_CODE_CERT_STORE": "bundled"
  }
}
```